Dana runs a small online candle shop and handles its Klaviyo account herself between packing orders. In one week she has questions about a signup form, a text-message promotion and a report she cannot read, and she wonders whether Claude has ready-made help for all of it in one place.

The Claude plugin marketplace, at claude.com/marketplace/plugins, lists a plugin called Klaviyo Skills – Automations.app. According to its listing, it bundles 12 Klaviyo skills, each a named capability for one kind of task. The listing says they cover ecommerce flows, audiences, consent, email and SMS, signup forms, campaign testing, reporting, deliverability, and read-only API planning. Dana's three questions fall under signup forms, email and SMS, and reporting.

To get it, she opens claude.com/marketplace/plugins/klaviyo-skills-automations-app and selects "Add to Claude."